An internal operations assistant at a retail chain has collected hundreds of integrations, and every request describes all of them to the model "just in case." The engineer reasons that since repeated context is cached, the extra descriptions are close to free.

Anthropic's measurement says otherwise: unused tool definitions cost money even with prompt caching on. It ran a 20-issue triage job on Claude Sonnet 5, giving the agent its own two tools plus real definitions from public MCP servers, for totals of 7, 17, 52, 102, 252 or 502 tools. With every definition loaded, the mean run cost went from $0.55 at 7 tools to $1.02 at 502, nearly double, although no run ever called a catalog tool.

The engineer can mark the added tools `defer_loading` behind tool search. In the same measurement, that held the cost at $0.55 to $0.56 for every catalog size.